**A success message is not the last gate before checking the proxy**

No pod should show `Terminating` when you begin checking the proxy, even though the rollout has already reported success. With more than one replica, the checks also go pod by pod, addressing each by its name. To see statuses and names for a self-hosted Agent Proxy that serves Claude Code runners from Kubernetes, list the Deployment's namespace with `kubectl get pods` after `kubectl rollout status` prints its success message.